Every Friday afternoon, a growth analyst named Priyesh rebuilds the same summary of how each channel performed, and on the last day of each month he repeats the exercise for the campaign as a whole. The steps never change, yet he explains them from scratch each time, and the summary is sometimes late.

Claude offers two ways to handle recurring marketing reports like a weekly channel readout or a monthly campaign report. Priyesh can save the report as a skill, which is a repeatable set of steps written down for Claude, or he can run it on a schedule so that it's ready on time. One caution applies to the second route: scheduled tasks in Claude have their own approval mode, and a new one may be set to act without asking. He should open the task after creating it and check that mode.